An IP allowlist update through the Claude Admin API (beta) is all or nothing: it saves every change or none. The response holds the new list, sorted as text, and a new `ip_ranges_version`. In these response fields, text order places the IPv6 range between the two IPv4 ranges:

```json
"ip_ranges": ["198.51.100.0/24", "2001:db8::/48", "203.0.113.0/24"],
"ip_ranges_version": "689c039da40902589d41bbc4bfddb1afce63a936dfdc53d9a5243dd68cab4c91"
```